**Asset Roll Forward (TRES Finance report)**

Asset Roll Forward is a TRES Finance report in the Reconciliation Reports category, with the API type `ASSET_ROLL_FORWARD`. It has two tabs, Overview and raw_data (19 columns). Columns include Open Balance, Inflows, Outflows, Fees, Close Balance and Internal Transfers, all in token units (T), plus a boolean Safety Check. The tres-report-advisor catalog in the TRES Finance plugin for Claude Code lists it for auditor deliverables on asset movement, month-end reconciliation, treasury reporting and discrepancy investigation, which is done by filtering Safety Check = False.